**Q: How do I point an `ant apply` file at an environment that has no file in my repo?**

Write its ID. The Anthropic CLI's `ant apply` normally links Claude Managed Agents resources by relative path, such as `../environments/cloud.yaml`, and fills in the IDs for you. For a resource that your files don't manage, put the ID in the field instead: an agent ID looks like `agent_01...` and an environment ID like `env_01...`.

A deployment can mix the two styles, using a managed agent with an unmanaged environment (substitute the full ID):

```yaml
agent: ../agents/summarizer.md
environment_id: env_01...
```

Anything else in such a field is sent as written, so use either a path to a managed file or the resource's real ID.